Of 400 de novo binder designs, 378 expressed once their designers had added an expression proxy, and the organiser's blog posts recommended SolubleMPNN as a last check. The thresholds reference of the binder-gauntlet skill describes this result as coming from the one large public test of modern minibinder expression. That test was round 2 of the Adaptyv EGFR competition.